`create-settings-command.md`, an example Claude Code command in Anthropic's plugin-dev toolkit, reads the result of the AskUserQuestion tool by question index. The index is written as a string key, in quotation marks:

```
answers["0"]: enabled (Yes/No)
answers["1"]: mode (Strict/Standard/Lenient)
```

The key `"0"` gives the answer to the first question, on whether the plugin is enabled. The key `"1"` gives the answer to the second question, on the validation mode.